Two `oauth_scope` values mark the workload identity federation rules that an OAuth token can manage when enabling a rule for a workspace: `workspace:developer` and `workspace:inference`. An administrator whose rule has a different scope may have to use a Console session instead. The caller's own token still needs the `org:admin` scope. These limits apply to the Claude API endpoint Add Federation Rule Workspace, `POST /v1/organizations/federation_rules/{federation_rule_id}/workspaces`.